**`SaveAsPNG` with OpenCV**

`SaveAsPNG` is the OpenCV example in the Zoom plugin's raw video capture guide for writing a Zoom `YUVRawDataI420` frame as a PNG. It allocates a single-channel `cv::Mat` of `height + height/2` rows, copies Y to offset 0, U to offset `width * height` and V to offset `width * height * 5/4`, converts with `cv::COLOR_YUV2BGR_I420`, and saves with `cv::imwrite`.

```cpp
void SaveAsPNG(YUVRawDataI420* data, int frameNumber) {
    int width = data->GetStreamWidth();
    int height = data->GetStreamHeight();

    cv::Mat yuvImage(height + height/2, width, CV_8UC1);
    memcpy(yuvImage.data, data->GetYBuffer(), width * height);
    memcpy(yuvImage.data + width * height, data->GetUBuffer(), width * height / 4);
    memcpy(yuvImage.data + width * height * 5/4, data->GetVBuffer(), width * height / 4);

    cv::Mat bgrImage;
    cv::cvtColor(yuvImage, bgrImage, cv::COLOR_YUV2BGR_I420);

    std::string filename = "frame_" + std::to_string(frameNumber) + ".png";
    cv::imwrite(filename, bgrImage);
}
```